**How to calculate the saving from a cheaper Claude configuration**

An eval-driven search has picked a cheaper model and effort pair for your Claude app, and you need a percentage to report. The run that picked the winner is the selection round. The pre-registered confirm is a set of fresh runs of that same configuration, planned in advance.

1. **Take the headline from the confirm.** The reported result is the confirm's number. The selection round's number is not the headline.

2. **Average the fresh runs.** Report fresh-run means, and never the favorable end of a spread. One measured migration on a frontier-hard eval shows the gap:

| Comparison | Fresh-run means | Cheapest single selection pass |
|---|---|---|
| Winner vs. same model at high effort | -46% | -50% |
| Winner vs. old-model baseline | -43% | -48% |

The middle column holds the reportable figures.

3. **Find out how your eval harness prices cached tokens.** A harness's token ledger may count cache reads and writes differently from the way the Claude API bills them, which uses exact token counts from the cache breakpoints. The figures in the table came from the harness ledger.

4. **Re-price both arms if you quote API billing.** In that migration, re-pricing both arms on the API's basis made the reductions a few points smaller, and the baseline comparison moved from -43% to about -40%.

5. **Keep one basis per comparison and name it.** Two arms compare like-for-like under the ledger or under API billing, provided both use the same accounting. Ratios between cells on one basis are more robust than absolute costs.